A developer at a restaurant booking startup groups Claude Code usage by email address for a weekly team summary. Most rows work, but a few have no email and crash the grouping step.

The Claude Code Analytics API names whoever performed the activity in each record's `actor` field, and that field comes in two kinds. A `user_actor` holds `email_address` and represents someone who authenticated through OAuth, which is the most common case:

```json
"actor": {
  "type": "user_actor",
  "email_address": "developer@example.com"
}
```

An `api_actor` holds `api_key_name` instead and represents a user who authenticated with an API key. The crashing rows are most likely of this second kind.

To fix the summary, the code should check which kind of actor a record has, then group by `email_address` or `api_key_name` accordingly. One actor can have several records for the same day, so daily totals come from adding them up.